**We're adding a "generate full report" feature on the Claude API. One ordinary request, big token ceiling, wait for the reply. What could go wrong?**

The connection can disappear while you wait. Some networks drop idle connections after a period that varies, and a non-streaming request with a large `max_tokens` value is exposed to that. The request can then fail or time out without your ever receiving a response from Anthropic. Avoid a large `max_tokens` unless you use the streaming Messages API or the Message Batches API. Those two are the options to consider for long-running requests, especially any that take more than 10 minutes, so build the report feature on one of them.